**`subagents.predefined_agents` adds options without removing any**

`subagents.predefined_agents` names saved agents that a Claude Managed Agents (beta) agent can delegate to, but it is not an exclusive allowlist. Under the `multiagent_20261001` type (not offered on Amazon Bedrock), two defaults survive the list. The agent may still delegate to inline agents, the unsaved agents it defines while handing out work. It may also still use dynamic workflows, which run many agents in the background for large work. Each of these stays enabled until you turn it off yourself.